Every AWS region you use needs its own pass through one step of the zero data retention (ZDR) setup for end customers on Amazon Bedrock. The step's goal is to have Bedrock block models that would store requests or responses, which is done by setting the retention mode to `none` after checking your models. Accounts without ZDR are excluded. An account or project serving Claude Fable keeps its current mode, because `none` can block that model; contact your Anthropic account team instead. Enterprise Frontier Safeguards on the account or a project means asking the team first.